**`F<n>.patch` files are byte-faithful**

`F<n>.patch` is the patch file that the Claude Security plugin for Claude Code produces for finding number n, such as `F1.patch` for finding `F1`. The plugin's patch specification calls these patches byte-faithful: the diff that git wrote reaches the file unchanged. This holds for files with CRLF line endings and for files that are not encoded in UTF-8.